Information about a single matter is split by kind in Anthropic's ai-governance-legal plugin (claude-for-legal repository). Free-form working notes go in `notes.md`. Dated entries on events, decisions, drafts and reviews go in `history.md`. The client, counterparty, matter type, key facts and overrides are written to `matter.md`, and whatever skills produce for the matter can go in an optional `outputs/` subfolder. Together these make up the matter folder, `matters/<slug>/`, which the matter-workspace skill manages.